Tomas sells handmade knives online. His store is connected, yet when he asks for a cash forecast he is asked when his sales money reaches the bank. He assumed the store would already show that.

The connector map of Anthropic's Small Business plugin explains the gap. The Shopify connector holds orders, customers, products with images, stock levels and ShopifyQL analytics, and the shop record carries country and currency. It holds no payouts, because the connector's scopes exclude Shopify Payments. For that reason, settlement timing is asked of the owner and never inferred. Tomas supplies the timing himself.

One further limit shapes how skills check his stock: each Shopify inventory read takes one `productId`. That requirement is recorded in the plugin's shared file `connector-call-shapes.md`, which collects parameter shapes that tool descriptions do not make obvious.